During a demo of a stand-up comedy punch-up tool, an investor asks the developer an offhand question: if one of the Claude API features behind the tool stores something, do those jokes end up teaching the next model? The developer had assumed that storing and training went together, and promises to find out.

They are separate matters. Some Claude API features necessarily require storage to work, and Anthropic makes a commitment about whatever they retain: it is never used for model training without the customer's express permission. Adopting a feature that stores data therefore does not make that data training material.

The developer's follow-up email can say that the company, as Anthropic's customer, has not given express permission, so retained data from the tool is not used to train models.